**Why code execution time shows up beside unattributed traffic**

Code execution container time isn't a request, yet it is counted in the same usage report row as requests sent without a user profile ID (the `uprof_` value for an end customer). That is the `null` row you get from `group_by[]=user_profile_id` in the beta Usage and Cost Analytics API, on the Claude API or Claude Models on Google Cloud (Anthropic managed). Reading the row as purely missed attribution is therefore a mistake. Filter out the non-request usage by adding `product` as a grouping and disregarding rows with a `null` `product`.